A paraplanner asks for a closer look at how concentrated a client's account is. The platform's answer includes a warning on one fund, yet when he reads the concentration write-up the warning is absent from it. He finds it elsewhere, grouped with the other fund warnings, and wonders whether it was misplaced.

The placement is intended. Under the fund-health rules of Anthropic's Claude for Financial Advisors plugin, fund-health content (a connected platform's health flags on the funds held and the fund ideas beside them) goes where the running skill puts it, whichever read returned it. A skill is one of the plugin's workflows, written as plain instructions. When a flag comes back from a further read, such as concentration and flagged issues, it goes to the same place as a flag from the fund-health read. It does not go into that further read's own write-up.